**Less memory for refusal fallback requests with large images and PDFs**

Refusal fallback requests containing large images and PDFs began using less memory in the Anthropic C# SDK on 2026-12-09, with version 13.19.0. Their rewritten bodies ceased to turn `+`, `<`, `>`, `&`, `'`, backticks and most non-ASCII text into `\uXXXX` escapes. Although the text of the body looks different, the JSON means the same thing as before. The helper that does this rewriting is `BetaRefusalFallbackHandler`.